# How direct-message buttons bring Claude Tag into channels

With Claude Tag, a Slack member can talk to Claude in a direct message, and two buttons in that conversation can make Claude a member of a public channel.

The first belongs to the welcome message. This is the introduction that Claude posts the first time a member opens a direct message with it. It suggests a few public channels and places an **Add to channel** button with each. Selecting one of those buttons makes Claude join that channel.

The second is **Approve and post**. Suppose a member has Claude draft a message, inside the direct message, for a public channel that Claude hasn't joined. Approval has two effects: Claude posts the message in the channel the member named, and Claude joins that channel. The member may be thinking only about the post, but the membership comes with it.

Both joins look the same in Slack's audit log. Claude carries them out with the `channels:join` permission that it holds itself, so the log lists the Claude app as the actor and leaves the inviter empty. The person's selection isn't visible there. An entry like this is expected behavior and doesn't point to a configuration fault.

A slash command leaves a different record:

```
/invite @Claude
```

Slack logs an invite as the action of the member who issued it. A workspace that wants a person's name on every join in the audit log should ask members to add Claude this way and not through either button.